**Q: My manager expects our Claude support chatbot to resolve every inquiry with no humans involved. Is that the normal target? She also wants a speed goal.**

The typical target is lower. The share of customer inquiries a chatbot successfully handles without human intervention is called the deflection rate, and a typical aim is 70–80 percent. Where you land depends on how complex the inquiries are.

For speed, the business-impact metric is average handle time (AHT): how long the chatbot takes, on average, to resolve an inquiry. AHT varies widely with the complexity of the issues, so the goal is a comparison. Generally, aim for the Claude chatbot's AHT to be lower than that of your human agents.